Suppose a Mac user likes opening Claude by double-tapping Option but wants the Caps Lock key back after trying dictation. Giving up one does not mean giving up the other, because Claude Desktop's quick entry treats its two shortcuts independently. That user disables the voice shortcut and keeps the quick access shortcut. The reverse is possible too, as is turning off the pair. These changes are made in **Settings > Desktop app**, or in the older Settings layout in **Settings > System** under **This computer**.